**Auditing each Claude Code request or routing by data sensitivity**

Two needs lead to the same recommendation from Anthropic: an audit log at the level of individual Claude Code requests, and traffic routing based on data sensitivity. In both cases the advice is to place a gateway between developers and the provider, with the caveat that gateway sessions don't qualify for the HIPAA configuration. An organization can pick another LLM gateway or self-host a Claude apps gateway, which logs each request with IdP (identity provider) identity.